**A session total that looks too high**

Oyelaran reports monthly tool adoption for a university IT department. His count of Claude Code sessions seems inflated, and he suspects that staff who open the `claude agents` dashboard are being tallied alongside real conversations.

The OpenTelemetry metric `claude_code.session.count` goes up at the start of each session, and its `start_type` attribute records how the session was started. There are four values: `"fresh"`, `"resume"`, `"continue"`, and `"agents_view"`.

The last one explains the inflation. `"agents_view"` identifies the `claude agents` dashboard process, which is a local UI that the user launches rather than a conversational session. Oyelaran can exclude that value from his main chart so that only `"fresh"`, `"resume"`, and `"continue"` remain, and chart dashboard launches separately by filtering for it.